Carla inherited a TypeScript agent that answers questions about a museum's catalog files. Its logs show a warning labeled `CLAUDE_SDK_CAN_USE_TOOL_SHADOWED`, and she isn't sure whether something is broken.

In a TypeScript app built on the Claude Agent SDK, this warning means some tool calls can be approved without reaching the `canUseTool` callback, the function the app supplies to approve or reject calls. The warning's text identifies the option responsible:

- Text starting with `canUseTool will not be invoked: permissionMode 'bypassPermissions'` points to `permissionMode: 'bypassPermissions'`.
- Entries listed after `canUseTool will not be invoked for:` point to `allowedTools` entries that are only a tool name, such as `"Read"`.

Carla compares this with what she wants checked. If the callback already receives every call she cares about, she can leave the configuration as it is.